**I've built evals before, and I assume the Eval-Driven Agent Development workshop scores slide decks purely by asking a model. Is that how it works?**

Only in part. Grading in this Anthropic Code with Claude workshop combines two methods: programmatic checks, which are written in code, and an LLM judge, which is a language model that assesses the output. Both are covered by the `eval` npm script:

```bash
npm run eval -- technology
npm run eval -- --all
```

Passing a task name such as `technology` grades the deck for that one task, while `--all` grades the decks for every task. The decks being scored come from the workshop's slide-generating Claude Managed Agent.